**Which ID comes first when changing a federation rule's workspaces**

Taking a workspace off a federation rule with the Anthropic TypeScript SDK starts from the workspace ID, even though the DELETE path contains the rule ID as well. That call is `client.organization.federation.rules.workspaces.remove`, and it yields a `WorkspaceRemoveResponse`. Viewing or extending the rule's workspaces works the other way, with the federation rule ID in first position. Viewing is `list`, which gives a `FederationRuleWorkspacesPageCursor`, and extending is `add`, which gives a `FederationRuleWorkspace`.

```
// DELETE /v1/organizations/federation_rules/{federation_rule_id}/workspaces/{workspace_id}
client.organization.federation.rules.workspaces.remove(workspaceID, { ...params })

// GET /v1/organizations/federation_rules/{federation_rule_id}/workspaces
client.organization.federation.rules.workspaces.list(federationRuleID, { ...params })

// POST /v1/organizations/federation_rules/{federation_rule_id}/workspaces
client.organization.federation.rules.workspaces.add(federationRuleID, { ...params })
```